After a reorganization, Samuel's connector report started showing rows with a blank team label, and his spreadsheet merged them all into one line because it used the label as the lookup key. He administers a Claude Enterprise organization and pulls data with a `read:analytics` API key.

In Get Connector Usage (`GET /v1/organizations/analytics/connectors`), the readable label is `rbac_group_name`, the resolved display name of an RBAC group. It appears alongside `rbac_group_id` when name resolution is available. The name is null if the group has been deleted or if its name could not be resolved, which would account for his blanks.

The stable key is `rbac_group_id`, the tagged `rbac_group_...` identifier present when the request includes `group_by[]=rbac_group_id`. Samuel should key his rows on that id, show `rbac_group_name` only as a label, and print the id whenever the name is null.